A user whose request was refused by a Claude model should still get an answer even if the discounted retry on another model fails. That failure is the less common outcome, since the refusal's credit token usually redeems on the first attempt. When the Claude API does reject the retry with a 400 status, the right response is to step down to a simpler retry. This is the recovery approach for fallback credit, the beta enabled by `fallback-credit-2026-07-01`.